The Greptile plugin for Claude Code lets a developer view and resolve the review comments that Greptile leaves automatically on pull requests (PRs). Greptile is an AI code review agent for GitHub and GitLab, and the plugin brings its PR comments into Claude Code directly. According to the plugin's listing on the claude.com marketplace, this eliminates context-switching between the terminal and the browser.